People who want to reach India's official government statistics by asking in natural language can find a listing for that purpose in the Claude marketplace. Its tagline reads "India's official statistics via natural language," and it can be added to Claude from the listing page. That listing is called MoSPI, which shares its name with India's Ministry of Statistics and Programme Implementation.